The use-case index of `zoom-general`, in the partner-built Zoom plugin of anthropics/knowledge-work-plugins, has five guides on meeting management. "Meeting Automation" creates, updates, and manages meetings programmatically. "User and Meeting Creation" provisions users and schedules meetings in one flow. "Meeting Details with Events" combines REST retrieval with webhook event streams, and "Retrieve Meeting and Subscribe Events" joins a REST meeting fetch with event subscriptions. "High-Volume Meeting Platform" builds distributed meeting creation and event processing with concrete fallback patterns.